An aquarium-supply retailer scripts nearly all of its Claude access setup. One item never makes it through: a grant that would let a job act with the `workspace:manage_tunnels` scope. The developer keeps adjusting the request, suspecting a typo.

The request is not the problem. In Workload Identity Federation (WIF), such a grant is a federation rule, which binds an identity provider to a service account and carries an `oauth_scope`. Through the Claude Admin API, OAuth-authenticated callers may create or modify rules with only two scopes: `workspace:developer` and `workspace:inference`. A rule with any other scope, including `workspace:manage_tunnels` and `org:admin`, is created and edited in the Claude Console.

The retailer therefore sets up this one rule by hand in the Console, returns there for any later edit, and leaves the `workspace:developer` and `workspace:inference` rules in the script.